**Q: I'm new to the Office side of Claude. Our company wants the add-in to send requests through our own cloud account. Is there a tool for that, and how do I get it?**

Yes. Anthropic's GitHub repository anthropics/financial-services contains a plugin called `claude-for-msft-365-install`. It is admin tooling that configures the Claude Office add-in to call your organization's own cloud instead of Anthropic's API. Installing it takes two commands, one that adds the repository as a plugin marketplace and one that installs the plugin from it:

```bash
claude plugin marketplace add anthropics/financial-services
claude plugin install claude-for-msft-365-install@claude-for-financial-services
```

Once it is installed, run `/claude-for-msft-365-install:setup` inside the session to start the interactive setup wizard.